**Q: What's the Stripe project at Magnific? Will Claude be paying for things?**

That is the plan, described as a next step in Anthropic's case study on Magnific, the AI creative platform. Magnific said it was working with Stripe to add agentic payments to its MCP server, which exposes Magnific's tools to people working in Claude. The payments would run through the Machine Payments Protocol, an open standard that Stripe co-authored so agents can pay for services themselves. Given a brief with a budget cap, such as "a launch campaign for the new collection, no more than $50," Claude would price each step, generate the assets and pay as it goes.